As a credential source, `fromEnv()` is only a fallback in the Anthropic Java SDK v3 (Claude API version `2026-10-21`). It supplies a credential when the builder has none. Once `apiKey`, `authToken` or `configurationProvider` is set, before or after the call, `fromEnv()` takes no credential from the environment or from a profile on disk.

```java
AnthropicClient client = AnthropicOkHttpClient.builder()
    .fromEnv()
    .apiKey(apiKey) // the only credential
    .build();
```

Under v2, a key or token that `fromEnv()` found could be sent as well as the one in code, or instead of it.